**Q: When I search the Claude apps gateway admin API by someone's email, does that value get recorded anywhere outside the gateway? I assume the paging token at least is meaningless.**

It can be recorded, and the token isn't meaningless. Four parameters ride in GET query strings: `q=` (substring search), `user_ids[]=`, and `page=`, plus `actor_ids[]=` on the cost report at `GET /v1/organizations/analytics/cost`, which requires gateway v2.1.317 or later. Any proxy or load balancer in front of the gateway captures them in its access logs. A `page=` token contains the identifying values of the previous page's last row, encoded as base64url, so it belongs on the list with the others. If your policy on personally identifiable information (PII) in logs is strict, scrub these four parameters at the proxy or load balancer.